**Experienced dev here, first week with Claude Tag. When I ask for a code change from Slack, where do the edits happen and how do they get back to our repo?**

They happen in the session's sandbox, the ephemeral cloud environment built for your Slack thread, and not on your local machine. Claude clones your GitHub repositories into that sandbox, edits them there, and pushes the changes back to GitHub as a branch or a pull request. For code work, the result is usually a draft pull request opened under the Claude GitHub App, with the link posted in the thread. If you want edits made in your own checkout, Claude Code in your terminal or IDE is the better fit.